**We're on Amazon Bedrock and want to vary effort per message. Which Claude models allow it, and where does the beta flag go for InvokeModel?**

Per-message `effort`, a beta set through a system message's `output_config`, has two Bedrock model lists.

On Claude in Amazon Bedrock it covers Claude Fable 5.1, Claude Mythos 5.1 and Claude Opus 5.5.

Through the InvokeModel API it covers Claude Opus 5.5, Claude Opus 5.6, Claude Sonnet 5.6, Claude Fable 5.1, Claude Fable 5.2 and Claude Mythos 5.2. Claude Mythos 5.1 is absent from this second list.

For InvokeModel, the beta value belongs in the `anthropic_beta` array of the request body, shown here as a JSON fragment:

```json
{
  "anthropic_beta": ["mid-conversation-output-config-2026-07-01"]
}
```